An engineer in finance may want to compare a problem with peers, hear how others have used the capabilities that the Model Context Protocol (MCP) already has, or learn which MCP Working Group is relevant and where contributions are possible. All three needs are served by an open industry forum: the meetings of the Financial Services Interest Group, known as FSIG.